**Q: How do I kill a Claude for Government admin API key, and is there a grace period in case I pick the wrong one?**

There is no grace period. Revoking takes effect immediately and can't be undone, and the next request made with the key returns a 401 error. Check that you have the right key before confirming.

To revoke a key created in the organization admin portal:

1. Go to **Settings > Admin API keys** in that portal.
2. Find the key by the last characters shown in its **Key** column.
3. Click **Revoke** in the key's row.
4. Click **Revoke** in the dialog.

If you revoke the wrong key, create a new one for the tool that used it.